A datasource filter limits a Glean search to results from a named app, such as `slack`. The enterprise-search skill's Glean API reference, in Anthropic's claude-tag-plugins repository, says to retry the search without this filter whenever the filter returns nothing, since the backend may use a different name for that app than real Glean does. It also notes that backends may expose additional internal datasource names, for things like wikis, ticketing and people directories.